**Q: Where do I get the token to call my Claude Code routine over HTTP? And can I look it up again later?**

You generate it in the Claude Code web UI. The routine, your saved prompt, repository and connector configuration, is listed at claude.ai/code/routines. From there:

1. Open the routine for editing.
2. Under **Select a trigger**, click **Add another trigger**.
3. Choose **API**.
4. In the modal window, click **Generate token**.

Copy it right away, because the token is displayed once and cannot be retrieved afterward. It is the bearer token for the experimental routine fire endpoint, it begins with `sk-ant-oat01-`, and it works for that one routine only.